Diego wrote a button that forwards bug reports to his engineering team. During a trial run the forwarding code threw an exception, and the tester who clicked got no answer in the chat at all.

The fix appears in the Actions Specification (v2) of the email-agent demo in the anthropics/claude-agent-sdk-demos repository. Every action template exports a `handler`, the async function that executes the one-click action, and the call to it is wrapped in try/catch:

```typescript
try {
  result = await handler(params, context);
} catch (error) {
  return {
    success: false,
    message: `Action failed: ${error.message}`
  };
}
```

A thrown handler error therefore becomes a failed result. With this TypeScript around his call, Diego's exception turns into an object with `success: false` and a `message` that starts with `Action failed:` followed by the error's own text, which the tester can report back to him.